# Interview practice: configuring Anthropic's SDK clients for Amazon Bedrock

These questions cover the clients that call Claude on Amazon Bedrock's `bedrock-runtime` endpoint, each with a strong answer.

**"Which connection options does the Python client accept?"**
`AnthropicBedrock`, imported from `anthropic`, accepts `aws_access_key`, `aws_secret_key`, `aws_region` and, for temporary credentials, `aws_session_token`.

**"And in TypeScript?"**
The class has the same name and is the default export of `@anthropic-ai/bedrock-sdk`. Its options are `awsAccessKey`, `awsSecretKey`, `awsSessionToken` and `awsRegion`.

**"Must the keys be written into the constructor?"**
No. Both clients can fall back on the default AWS credential providers, for instance `~/.aws/credentials` or the environment variables `AWS_ACCESS_KEY_ID` and `AWS_SECRET_ACCESS_KEY`.

**"A laptop has its region only in `~/.aws/config`, and the code names no region. What happens?"**
The two languages part ways. Python looks at `AWS_REGION` / `AWS_DEFAULT_REGION`, then at the region of the boto3 session or AWS profile, so it finds the file's value. Had it found nothing, it would raise `ValueError`. TypeScript never reads that file for the region: it tries `AWS_REGION` and otherwise uses `us-east-1`.

**"Write the Java equivalent without explicit keys."**
Java attaches a backend that uses the default AWS credential provider chain:

```java
AnthropicClient client = AnthropicOkHttpClient.builder()
    .backend(BedrockBackend.fromEnv())
    .build();

Message message = client.messages().create(
    MessageCreateParams.builder()
        .model("global.anthropic.claude-opus-4-6-v1")
        .maxTokens(256)
        .addUserMessage("Hello, world")
        .build()
);
IO.println(message.content());
```

A careful candidate adds that this model, Claude Opus 4.6, doesn't support API version `2026-10-21` on Bedrock. The latest SDK sends that version by default, so the SDK should stay pinned to a version from before that change.